Chidi is a university librarian helping a research group map the papers on a candidate drug target. He runs the same query in several search portals and then fixes citation details one DOI at a time.

With the ToolUniverse integration, Claude can reach several literature and knowledge bases for him. PubMed holds biomedical literature, and Europe PMC holds open access biomedical literature. Semantic Scholar offers AI-powered literature analysis, OpenAlex is a comprehensive database of scholarly works, and Crossref handles DOI registration and metadata. OpenTargets adds insights for systematic drug target selection, which bears directly on the group's question.

The integration is a desktop extension, so Chidi installs it from inside the Claude Desktop App and describes the target to Claude. ToolUniverse only integrates these third-party services and is not responsible for their accuracy, completeness, or continued availability.